A conversation that starts on Claude Sonnet 5.6, Claude Fable 5.2, Claude Mythos 5.2, or Claude Opus 5.5 can switch models without losing earlier reasoning, if the destination is Claude Opus 5.6. The choice of destination matters: thinking blocks from Claude Sonnet 5.6, Claude Fable 5.2, and Claude Mythos 5.2 are unreadable to Claude Opus 5.5. Support for reading those thinking blocks is a feature of Claude Opus 5.6.